The owner of a translation bureau on a Claude Team plan tried letting staff work past their seat limits for a busy season. The season is over, and she wants no extra charges at all, rather than a low cap that she has to watch.

Usage credits can be turned off completely. Owners and Primary Owners of Team and seat-based Enterprise plans have this option, and it applies to the organization's members. The trade-off is direct: with credits disabled, a translator who reaches the usage limit for his seat cannot continue working in Claude and has to wait until his limits reset. She should warn her staff before making the change, since anyone used to continuing past the limit will now be stopped there.